**Q: What should my browser toolset methods return, and will the SDK trim huge page text for me?**

Look at the member's signature in `BetaAbstractBrowserToolset20260801`, the base class of the beta browser toolset in the Anthropic TypeScript SDK: it tells you the return type of each member tool. When a member returns a string, that string is text the model reads. For an action such as a click, keep it to one line at most.

The SDK does no trimming. Text from a reading member such as `get_page_text` is sent uncut, however long it is, so bounding its length is your driver's job.